**What tools does the Fulfil connector actually expose to Claude? I'd like the exact names.**

Fulfil's listing in the Claude marketplace names 15 tools for the connector, which links Claude to Fulfil, an ERP for growing e-commerce brands:

- `discover_tables`
- `execute_report`
- `fetch`
- `get_model_jsonrpc_api_docs`
- `get_model_rest_api_docs`
- `get_model_schema`
- `get_report_page`
- `get_report_schema`
- `get_table_schema`
- `list_models`
- `list_reports`
- `query_data_warehouse`
- `rpc`
- `search`
- `search_fulfil_docs`

The same listing says the connector lets Claude run built-in reports, run read-only SQL against the data warehouse, use model schemas and REST and JSON-RPC API docs, and make writes that follow the Fulfil app's permissions and workflow rules.